**Q: Is OpenTelemetry tracing on the Claude Platform still something I have to wait for? We run Claude through AWS, so I assumed we'd be left out.**

You are not left out. Anthropic announced that OpenTelemetry tracing became generally available on the Claude Platform, and the announcement explicitly included Claude Platform on AWS. It also named Claude Models on Google Cloud (Anthropic managed). A team that reaches Claude through Claude Platform on AWS is therefore covered by the general availability release, as is a team using the Anthropic-managed Claude models on Google Cloud. Note the qualifier on the Google Cloud offering: the one that Anthropic named is the Anthropic-managed one.